**Preserved-thinking check: permitted removals**

The preserved-thinking check is the Claude API's test that each replayed `thinking` block still matches the conversation that produced it. It applies to models such as Claude Fable 5.2, Opus 5.5+ and Claude Haiku 5.5. The check lets a client omit thinking only if the remaining blocks are one contiguous window of the originals. The oldest run, the newest run or both may go. Blocks adjacent within a single turn count as one. Where a compaction block is present, a front trim starts at the oldest thinking after that block.